**Q: I'm prototyping an MCP server on my laptop, but eventually clients will reach it remotely. Do I need to pick a particular language SDK for that?**

That plan doesn't narrow your choice of language. All official Model Context Protocol (MCP) SDKs support both local and remote transport protocols, the means by which an MCP client and server communicate. The list covers TypeScript, Python, C#, Go, Rust, Ruby, Swift, Java, PHP and Kotlin, across all three SDK tiers. Because each SDK follows the idioms of its own language, consult the SDK page for your language for its documentation and examples, and check there which protocol revisions it supports.